A sports-statistics bot gets a 400 error from the Claude API on long jobs that were interrupted twice. To keep its history short, the bot overwrites the previous interrupted response with the newest one before sending again.

That overwrite causes the error. The bot uses code execution, a server-side tool, and the interruptions are responses with `stop_reason: "pause_turn"`, returned when the API's server-side sampling loop reaches its iteration limit. A later response can open with the result of a tool call that appeared in an earlier one. If that tool call is missing from `messages`, the API returns a 400.

Every paused response therefore has to stay in the history, each as its own assistant message:

```python
# Wrong: discards the earlier paused response
messages[-1] = {"role": "assistant", "content": response.content}

# Right: keeps all of them
messages.append({"role": "assistant", "content": response.content})
```